Verifying a domain has two effects for a parent organization that uses the Compliance API Activity Feed. First, the feed begins recording account-level activities, such as `user_logged_out`, for members with addresses on that domain. Second, if the parent organization requires SSO, the requirement extends to the new domain for the same products. Every person with an email address on the domain must then use SSO, whether or not they are a member, and anyone missing from the identity provider is unable to sign in.